**I need per-person Cowork stats in our BI tool. Is there an API, and what does it break down?**

There is, provided you're on the Enterprise plan; the Analytics API isn't offered on other plans. It gives programmatic access to Claude Cowork usage data, aggregated per day. For each user, per day, it reports:

- distinct sessions started
- tool actions completed
- dispatch turns (autonomous background work, exclusive to Claude Cowork)
- messages sent
- skill invocations, total and distinct
- connector invocations, total and distinct

Usage from members who have the unified Claude experience is reported under "Chat and Cowork unified" instead of Chat or Cowork, so include that category when you add up Cowork messages.